**My Claude Managed Agents session went idle and I have a list of events. Which one holds the answer, and how do I tidy up after?**

The reply is in the events whose `type` is `agent.message`. Each has `content` blocks, and joining their `text` gives you the full response. In the Python SDK:

```python
events = client.beta.sessions.events.list(session.id).data
agent_events = [e for e in events if e.type == "agent.message"]
reply = "".join(b.text for e in agent_events for b in e.content)

client.beta.sessions.archive(session.id)
```

If the system prompt told the agent to answer in raw JSON, `json.loads(reply)` turns the string into a dictionary. The last line archives the finished session. Placing that call in a `finally` block means it runs even when parsing fails or a polling loop times out.